Cowork session folders in third-party (3P) deployments of Claude Desktop were shortened in two releases, to make file paths less likely to exceed Windows path-length limits. Version 1.32352.0 (2026-08-17) gave new sessions much shorter folder names on disk and advised that tooling matching the `local_` prefix should also match the new names. Version 1.32885.1 (2026-08-18) stored new sessions' Claude Code transcripts under a short fixed folder name, which the bundled Claude Code 2.1.234 supported. Existing sessions were left unchanged each time.